Indexing delay is one reason Claude's Microsoft 365 connector may not find a document. Files that were uploaded recently can take time to index. If you've just added a document to OneDrive or, with a work or school account, to SharePoint, and Claude can't locate it, wait and then retry your request.